After a batch of posts has been scheduled, the owner of a cleaning company wants proof that everything landed in HubSpot and a way to make changes. The social-content-engine skill in Anthropic's Small Business plugin ends HubSpot staging with a verification step. Once all posts are staged, Claude queries the scheduled queue:

```
GET /marketing/v3/social/posts?status=SCHEDULED&campaignId=<campaign_id>
```

The results are shown in a table with the date, channel, first 60 characters of the caption, and status. Claude also provides the direct campaign link, `https://app.hubspot.com/content/{portalId}/social/campaigns/{campaign_id}`. It then tells the user: "Posts are scheduled and will publish automatically. You can cancel or edit any post in HubSpot before the send time." The owner therefore has until each send time to alter or remove a post.